A zoo's developer keeps a table that assigns each Claude project to a department by ID. After the keepers upgraded their feeding-schedule project, the department's activity line sank and an unassigned project appeared.

Both effects are expected in the Claude Enterprise Analytics API. Upgrading a classic project archives it and creates a project in the new projects experience with its own `chan_` ID. The chats stay in the classic project. The same piece of work can then show up under two IDs, one on `/v1/organizations/analytics/apps/chat/projects` and one on `/v1/organizations/analytics/projects`, and no field links them. Usage in the new projects experience is not counted in classic project figures, so those figures can drop as people adopt it.

Since the API offers no link, the developer has to add the `chan_` ID to the department table herself and pull figures from both endpoints.